**Q: Once I've added the binder-gauntlet skill, I can just start the session and get the design software installed as we go, right?**

No. Anthropic's Binder Gauntlet guide, which covers the `binder-gauntlet` skill for de novo miniprotein binder design, says to install the design and prediction tools before the session starts. Where they go depends on your route. On Route A, where Claude Code and the tools share one GPU machine, you install them on that machine. On Route B, where GPU steps run as batch jobs on a Kubernetes or Slurm cluster, they belong in the container image that your jobs use.

The guide sets two further rules for this step. Install each tool from its own repository, and check each tool's licence against your organisation's policy.